**Handling the `tool_use` stop reason**

The `tool_use` stop reason signals that Claude has called one or more tools. The Python loop in the Claude Cookbook recipe "Tool search with embeddings" (November 24, 2025) handles it by iterating over `response.content`, which can mix `text` and `tool_use` blocks. From each `tool_use` block it reads the name, input and ID, and it collects one `tool_result` per call with `tool_use_id` set to `block.id`.

```python
if response.stop_reason == "tool_use":
    tool_results = []
    for block in response.content:
        if block.type == "text":
            print(f"\nASSISTANT: {block.text}")
        elif block.type == "tool_use":
            tool_name = block.name
            tool_input = block.input
            tool_use_id = block.id
```